**Q: One node in our self-hosted Claude Managed Agents deployment is a release behind. Is that a blocker for workload authorization grants, and what else should be ready?**

Upgrade it first. Workload authorization grants (beta), which get each agent an OAuth access token, call for the latest release on every server. You also need an API client that points at your server, plus an issuer and signing key that no other deployment uses.

Guard the signing key closely. Its holder can sign as any agent, and a leaked key keeps working until every authorization server has dropped it.

Beyond your own deployment, you need an authorization server that fits (or Keycloak with extra setup) and a streamable HTTP MCP server at an `https` URL without a query or `%`.